**Q: I have four long financial PDFs and one question that spans all of them. Do I have to send everything to Opus?**

You don't. The Claude Cookbook recipe "Using Haiku as a sub-agent" (published March 13, 2024) splits the work between two models through the Claude API and the Anthropic Python SDK. A sub-agent there is a model call that handles one piece of the job. Claude Haiku 5.5 sub-agents pull the relevant information out of the PDFs, and those extractions run concurrently. Their outputs are merged into one block of text. That block goes, along with your question, to the more powerful Claude Opus 5.5, which writes the final answer. The recipe demonstrates this on Apple's four quarterly statements for fiscal 2023, asking how net sales changed from quarter to quarter.